**Q: On my Max plan, Opus 4.6 in Claude Code seemed to think less hard from early March 2026. Was something changed, and can I ask for more on one tricky prompt?**

Yes. Claude Code 2.1.68 (March 4, 2026) made medium the default effort level for Opus 4.6 for Max and Team subscribers. The release notes described medium effort as working well for most tasks and as the sweet spot between speed and thoroughness. The default could be changed at any time with `/model`.

For a single hard prompt, the same release brought back the "ultrathink" keyword, which enables high effort for the next turn:

```
ultrathink: find out why this test fails only on the second run
```

Use `/model` to change the setting itself, and "ultrathink" when only the upcoming turn needs high effort.